An admin's configured retention periods take over in Claude Desktop on third-party clouds from 12 pm PT on December 17, 2026, for version 4.16336.0 and every later version. The reason, per Anthropic's changelog entry dated November 3, 2026, is that these versions stop honoring the setting that had kept idle sessions from deletion. That deprecated setting is Suspend session deletion, set through `sessionRetentionHold`.